Dmitri's Node.js service for an events agency fires Zoom requests as fast as jobs arrive, and he needs to slow it down from his own side so that it stays within Zoom's limits. The Zoom plugin for Claude's meeting-automation guide does this with the JavaScript library `bottleneck`, creating a limiter with two options:

```javascript
const Bottleneck = require('bottleneck');

const limiter = new Bottleneck({
  minTime: 100,  // 10 requests per second max
  maxConcurrent: 5
});
```

Setting `minTime: 100` caps traffic at 10 requests per second, as the guide's comment notes, and `maxConcurrent` is set to 5. Ten per second equals the lowest per-second figure in the guide's rate-limit table, the one for Heavy API calls on the Pro plan. This is client-side rate limiting: the pacing happens in Dmitri's code before requests reach Zoom.